After sending an invitation, an administrator at a consulting firm on Claude Enterprise wants her script to confirm that the new analyst will land in the intended access groups, instead of checking by hand weeks later.

The response to the Claude API's beta Create Invite endpoint, `POST /v1/organizations/invites`, answers that. The returned `BetaOrganizationInvite` object includes `rbac_group_ids`, an array of strings holding the role-based access control (RBAC) group IDs recorded on the invite. This applies to Claude Enterprise organizations, and the groups are assigned to the user when the invite is accepted, not when it is created. With no groups recorded, the field is an empty array:

```json
"rbac_group_ids": []
```

Her script can compare this array with the IDs it sent and flag any difference.